**Web fetch and web search API changes are logged separately**

An organization's web fetch API setting has its own entry in the Compliance API activity feed (`GET /v1/compliance/activities`), so watching only for `web_search_api_settings` does not cover it. The before and after states are object-valued, held in `previous_value` and `current_value`, and either can be null or omitted. Among the `updates` of a `ClaudeOrganizationSettingsUpdated` activity, the entry to match has the type `web_fetch_api_settings`.